Requirements for the Anthropic Terraform provider (beta) come to three items, one of them conditional:

* Terraform, version 1.11 or later
* The `ant` CLI
* An organization with access to Claude Managed Agents, which is needed for Managed Agents resources

The third item matters for a configuration that contains resources such as `anthropic_beta_agent` or `anthropic_beta_environment`. The first two are listed for any use of the provider.